A real estate team lead makes a separate map for each client search. She needs to start new ones, find old ones, change a few, throw out the closed deals and send the rest along. Before adding anything to Claude, she wants to know whether those chores are covered.

The Felt Maps plugin on the Claude marketplace, which connects Claude to the Felt GIS platform, lists six tools for whole maps:

```
create_map
get_map
update_map
delete_map
list_maps
share_map
```

Going by their names, `create_map` matches starting a client map, `list_maps` and `get_map` match finding and retrieving one, `update_map` matches changes, `delete_map` matches cleanup, and `share_map` matches sending it out. The plugin also includes a tool called `who_am_i`, which appears first in its tool list.